**Q: What kinds of jobs is the statistical-analysis skill in Anthropic's Data Analyst plugin meant for?**

The skill's own description names five situations. It reads: "Use when analyzing distributions, testing for significance, detecting anomalies, computing correlations, or interpreting statistical results." The same description says that the skill applies statistical methods including descriptive stats, trend analysis, outlier detection and hypothesis testing.

So the list covers both producing numbers, as in computing a correlation or running a significance test, and reading results that already exist. The skill ships with the Data Analyst plugin, `data@knowledge-work-plugins`, in Anthropic's knowledge-work-plugins GitHub repository.